**Anthropic's outbound addresses are shared**

Anthropic's outbound IP addresses, the ranges it uses to send requests to systems such as your MCP server, are common to all Anthropic customers. A request from one of them proves that it came through Anthropic. It reveals nothing about which customer sent it. For that reason, an allowlist of these addresses shouldn't serve as your only access control.